**Q: I thought only Anthropic could make MCP Servers for Claude. Do I have to wait for them to support the service I use?**

No. Anyone can create a Model Context Protocol (MCP) Server implementation. An MCP Server is a wrapper around an outside service that offers ready-made tools Claude can use, and its authorship is not limited to one company. Often the service providers themselves make their own official implementations. AWS, for example, might release an official MCP Server with tools for its various services. A server for the service you use could therefore come from that provider or from another developer, and you can also write one yourself.